Ayesha works long hours in the Code tab of the Claude Desktop app and would like something other than a plain background behind her conversation.

A Claude Code mod can supply a backdrop there. The mod calls `$.theme.set` with a `backdrop`, then draws it in a `ui.render` hook at the `Backdrop` render site, one of the places where a mod can draw. Calling `$.theme.clear()` takes it off again, and it clears the session's theme no matter which mod set it.

```javascript
// This form needs v2.1.323 or later
await $.theme.set({ backdrop: { scene: 'night-sky' }, overrideColorScheme: 'dark' })

// Later, when she asks to remove it
await $.theme.clear()
```

Both `$.theme.set` and `$.theme.clear` need Claude Code v2.1.319 or later. Backdrops aren't drawn in the terminal, so Ayesha won't see hers in a terminal session.